Indexing into `.data` after a `list()` call in the Anthropic Python SDK reaches only the items on the current page. This pitfall applies to any `list()` method, including the one for Claude Message Batches. For the full set, iterate over the returned object directly, which triggers auto-pagination through all pages.

```python
listing = client.messages.batches.list(limit=20)

this_page = listing.data                   # current page only
all_ids = [batch.id for batch in listing]  # every page
```